A teacher starting a new term finds that many pupils in her crowded classroom can't follow this year's material because they never mastered what came before. Rising Academies, which built the Claude-based math tutor Rori, recognized this pattern from its work with schools across Africa: in most educationally disadvantaged regions, many learners move through the curriculum without mastering critical skills, and the resulting knowledge gaps compound over time. Owen Henkel, Product Manager at Rising Academies, links it to class size, saying that students in large classes often receive minimal individual attention. In his account, learners then meet increasingly complex material before mastering fundamentals, "like attempting college chemistry without the necessary background knowledge."